Which model writes the summary when an application asks the Claude API to condense a conversation? It is the one named in that request, working with the request's own system prompt, thinking settings and tools. An agent that defines, say, a search tool will have the definition read but will not see the tool run. These rules govern the summarization call of on-demand compaction, in beta under the `compact-2026-09-04` header.